# Questions and Answers: Claude Agents Inside Notion

These answers draw on Anthropic's case study of Notion, a collaborative AI workspace that built agent orchestration on Claude Managed Agents, Anthropic's suite of APIs for building and deploying cloud-hosted agents.

**What showed Notion that customers wanted native agents?**
Customers started building the integration themselves. After a demo of agents working on a kanban board went viral, they combined webhooks and custom servers to run Claude inside Notion. Product Manager Eric Liu said people were "willing to jump through hoops" for a native experience and wanted Claude most.

**What do engineering teams use it for?**
They use it for prototyping. A product manager's recorded meeting note is transcribed by Notion into action items, and Claude writes the code.

**Is it useful to people who do not write software?**
Yes. Non-technical teams have Claude generate client deliverables, including sample websites, brand strategy decks and presentations. Supported artifact formats include PDFs, PowerPoints, websites and code.

**Does someone have to maintain the agents' skills by hand?**
The case study says performance improves over time without manual maintenance. Notion keeps a shared skills database, which holds the skills that future sessions draw from. Claude identifies lessons in finished tasks and updates those skills.

**What results have Notion's enterprise customers seen?**
The customer figures are reported for the everyday AI features that Claude powers alongside agent workflows. Remote saves an estimated 10 minutes per search over 300 queries a day. Osaka Gas estimates a 35% reduction in time spent looking for information. At dbt Labs, eliminating the need for separate AI tools saves over $35k annually.